**Why Transcription Was Not Enough: The Problem Attention Set Out to Solve**

Sales reps spend part of each day on work that follows a call: updating fields in the CRM (customer relationship management system), writing follow-up emails and logging notes. Attention is a company that built a platform of AI agents to automate this administrative layer of sales. The product uses Claude, through the Claude Platform, as its reasoning engine, and it aims to act on a call as well as transcribe it.

Stewart White, Attention's VP of Growth, said the company realized early on that transcription alone fell short: "Sales teams did not need more text; they needed action." Acting on calls placed three demands on the underlying model.

The first was rigor. Attention's platform evaluates calls against strict qualification frameworks. One is MEDDIC, whose letters stand for Metrics, Economic Buyer, Decision Criteria, Decision Process, Identify Pain and Champion. The evaluation has to avoid two failures: hallucinating details, and giving advice too generic to act on.

Scale was the second. White said Attention needed "a model with a massive context window that didn't degrade in performance as data volume increased." A context window is the amount of text a model can take in at once.

The third demand, tone, decided the choice of model. Reps won't use outputs that sound robotic, so Attention tested several leading models before it selected Claude. In White's account, Claude was the only one that consistently produced warm, empathetic and human-sounding outputs right out of the box. Anthropic's case study on Attention names the models involved as Claude Haiku, Sonnet and Opus, without version numbers.